**We already report against SOC 2 and ISO 27001. Am I right that Anthropic's recommendations on AI-accelerated offense mostly line up with controls we track anyway?**

Yes, by Anthropic's account. In "Preparing your security program for AI-accelerated offense," Anthropic said that for organizations reporting against SOC 2 and ISO 27001, the recommendations map directly onto controls they are already tracking. It also acknowledged that many of the pieces of advice are already part of the existing security consensus. What Anthropic contributed is the ordering: it prioritized the advice according to which controls it has seen hold and which it has seen degrade.